An operations lead has been asked to list what an AI rollout might change besides hours saved. She needs examples that touch shared knowledge, new hires and customer relationships.

The HubSpot case study on Claude names one result in each area. For shared knowledge, HubSpot built hundreds of Claude projects across teams to centralize context and best practices; a project, as HubSpot's Chief Marketing Officer Kipp Bodnar described it, combines the right context with strong instructions. For new hires, HubSpot accelerated developer onboarding, which enabled new engineers to ship to production faster. For customer relationships, HubSpot shifted its customer success conversations from product-focused to business outcome-focused. All three are outcomes that the case study reports for HubSpot's own teams.